"$0 unfunded" on a meeting document tells an advisor that a client's commitment to a fund is fully drawn. If the platform simply doesn't carry that field and returned an empty or zero value, the statement may be wrong. To avoid this, such cells read "not available" rather than `$0` or `0%`, and zeros appear only where the platform reports them as real values for the field. The rule governs the position table built by alts-brief in Anthropic's Claude for Financial Advisors plugin.